An application may want both automatic resumption of unfinished turns and a way to handle refusals. In the Anthropic TypeScript SDK, stacking two middlewares is not an option for this, because `betaAutoResumeMiddleware` is incompatible with `betaRefusalFallbackMiddleware`. Keep the auto-resume middleware and cover refusals at the request level instead, using the `fallbacks` param wherever it is offered. After a turn has resumed, no fallback is attempted for it.